# Requests, model requests and tools: a lesson in Claude API trace vocabulary

OpenTelemetry records one run through a system as a trace, and each step inside it as a span. In a Claude Messages API trace, a request and a model request are different things.

A request is one call that creates a message. When the Messages tool runner, the Anthropic SDK helper that executes your tools and returns their results to Claude, sends a request, the name `anthropic.messages.create` shows up on two spans: an outer CLIENT span from the SDK and an inner SERVER span from the API. The pair describes a single request. A model request is a smaller step under the server span, named `anthropic.model_request`, and one request can hold more than one.

Take a run that uses web search and a custom `get_weather` tool. It has two requests and three model requests:

1. The first server span begins with a model request, continues with `anthropic.tool_use web_search`, and closes with a second model request that asks for `get_weather`.
2. The second server span, whose request carries the tool result, has one model request, which produces the final answer.

Who runs a tool decides where the boundary falls. Web search is a server tool, so the API runs it inside the request, as it does with MCP connector tools, and the tool span sits under the server span. The API does not run `get_weather`, so the first request ends, and the tool runner's `anthropic.custom_tool_use get_weather` span fills the gap before the next one.

The layering also affects arithmetic. A request's token usage is written on several of its spans, so a sum over all spans counts some tokens more than once. A correct total counts each token one time.